An Owner who opens an MCP tunnel's page in claude.ai and finds no **Connect tokens** section is looking at a research preview tunnel. Seeing **Beta token** or a **Beta** badge on the page points to the same conclusion. For these tunnels in Claude Enterprise, the first thing to read is "Upgrading from research preview", and the connect token replacement steps come after it.